**Why custom wording can vanish**

A platform engineer named Dele configured his university's LLM gateway to tell researchers, "You hit your monthly limit. Contact the lab administrator." In testing, Claude Desktop displayed something else, and the line about the administrator never appeared.

The wording is the likely cause. Claude Desktop looks for certain phrases in errors, and when a gateway's spend limit message contains one, the app can show its own card or text instead. Phrases to avoid include:

- "usage limit"
- "hit your limit"
- "hit your monthly limit"
- "out of usage"
- "budget exceeded"
- "credit balance is too low"

Dele's text contains "hit your monthly limit". He rewrites `error.message` in the gateway's HTTP `402` response as "You reached your monthly spend limit of $500. Ask the lab administrator for an increase.", which contains none of those listed phrases and still says who can help.